**Practice problems: predicting Claude's behavior when a CMEK key goes away**

In each problem, a Claude Platform workspace uses a customer-managed encryption key (CMEK), which the customer keeps in its own key management service (KMS).

**1. An engineer revokes Anthropic's access to the key at 09:00. A request in flight at 09:20 succeeds. Did the revocation fail?**
Not necessarily. Revoking access, like disabling the key, can take up to 1 hour to apply, and in-flight requests might succeed during that hour. Afterward requests fail. For a disabled key, Anthropic loses the ability to decrypt the protected data within about an hour.

**2. A key is disabled for three days and then re-enabled. What returns?**
Access to the data that the key protects returns. Requests that failed during those days are not retried, and retention periods ran throughout, because disabling doesn't pause them. Restoring revoked access carries the same two limits.

**3. The organization uses organization webhooks (beta) on the Claude API. Which events can it get in problem 2?**
It can get one after the key is disabled and another once the key works again. Removing Anthropic's access can trigger the first kind too. Certain cases send no event.

**4. A long KMS outage leaves the key unreachable. One job calls the Messages API, and another uses the Message Batches API. Which needs its own retry logic?**
The Messages API job does. Its failed requests return a 503 error with the code `cmek_key_unreachable`, and the caller can retry them. The Message Batches API does the retrying itself and stops when the key is available or the batch expires.